### `policyHelper` and server-managed settings

`policyHelper`, the Claude Code setting that runs an executable to compute managed settings, yields to server-managed settings. When those deliver the policy at launch, they outrank the managed source that names the helper, and the helper doesn't run. Should a later settings fetch report that the server-managed settings were removed, Claude Code runs the helper right then without waiting for the next launch. Its output governs the rest of the session, and if that run fails the session ends with the same message as a failed startup run.